Requests from a warehouse-picking agent on Claude Haiku 5.5 began failing with status 400 the day it gained a one-turn reminder. The agent's code marks whichever message comes last as the point to save for reuse, and the reminder is now last.

The reminder is a Claude API `role: "system"` message with `clear_at: "next_user_message"` (beta `mid-conversation-system-clear-at-2026-08-21`, same models and platforms as mid-conversation system messages). It renders for a single turn and is not cache-eligible, so `cache_control`, the marker that sets a prompt-cache breakpoint, is rejected on it with a 400. The breakpoint belongs on the user turn just before it:

```json
{"role": "user", "content": [
  {"type": "text", "text": "Plan the next aisle.", "cache_control": {"type": "ephemeral"}}
]},
{"role": "system", "content": "Load heavy items first.", "clear_at": "next_user_message"}
```